Halfway through a feature, Kofi renames a database column from `user_name` to `display_name`. Three Claude Code helpers are working on the frontend, the backend, and the tests, and all of them need to hear about it. He has been planning to paste the news between windows and check that each one saw it.

Claude Code agent teams handle the passing for him. In this experimental feature, enabled with `CLAUDE_CODE_EXPERIMENTAL_AGENT_TEAMS=1`, a lead session coordinates teammates, and any message a teammate sends is delivered to its recipient automatically.

Each message is addressed to one specific teammate by name. Reaching the whole team takes one message per recipient. If the teammate named backend makes the change, Kofi can tell it:

```text
Message frontend about the column rename, then send tests
the same message.
```